**Escalating a repeated download message during import**

An administrator of Claude Desktop on third-party (3P) gets involved once a user has rerun a claude.ai import and still reads that the import can’t start until a one-time download finishes. The pending download is the Claude CLI binary, the app's helper program. Any earlier version of that binary on the computer should not be removed. The troubleshooting steps for the administrator to work through are titled "Workspace or Claude CLI fails to download".